**Batch processing and async tools**

Batch processing isn't available with async tools, the Claude Messages API feature for tool calls that can keep running and accept results later. Two things mark a batched request as unsupported: the wait tool, which Claude calls to wait on running calls, and `status`. In a batch, a request that includes either one ends with an `errored` result.